**If `data_refreshed_at` says 14:00, may I treat everything before 14:00 as complete?**

Not safely. The timestamp, included in every response from the beta Usage and Cost Analytics API, gives a one-way assurance: usage later than that moment is missing or only partly counted. Usage earlier than that moment might also be missing or partial, so a 13:00 hourly row can still be incomplete even though it precedes the mark.

Your code also has to cope with the field being `null`. That happens when no data is available for any part of the range you requested, and in that case `data` is an empty list.